**Q: What is Brightdeck in the Claude marketplace? I saw the name and have no idea what it does.**

Brightdeck, also called A.I. Slides by Brightdeck, is a plugin listed in the Claude marketplace for making presentations. Its tagline reads "Create presentations and slides, compatible with PowerPoint." The listing says that it creates PowerPoint presentations right inside Claude, so the deck is requested in the Claude conversation itself. Both names refer to the same plugin: Brightdeck is the title of the listing, and A.I. Slides by Brightdeck is the name used in its description.